1Password for Claude, the integration in which 1Password fills sign-in credentials on a web page without Claude seeing them, appears for eligible users in Claude Desktop once it has been enabled for their Team or Enterprise organization. Enabling it at the organization level is only part of the setup. Each user also needs four things installed on a Mac: the 1Password desktop app, the 1Password browser extension, Claude Desktop, and the Claude in Chrome browser extension.